Pulling entities and relations out of thousands of documents means sending identical instructions and an identical schema with every request, while just the document changes. Running the work on `claude-haiku-5-5` already keeps it affordable at that scale. The repeated part can be made cheaper still: store the system prompt and schema in a cache and pay the full rate solely for each document's text. The Claude feature for this is prompt caching, and the saving depends on those instructions and that schema remaining unchanged.